**Stopped components that come back during a restore**

Components that you stopped ahead of a self-hosted Claude Managed Agents database restore can start again without your action, and your changes can be reverted. The cause is the automated sync of a tool that manages the deployment, Argo CD being one example. Disable that sync before restoring. It stays disabled for the whole procedure, until the full deployment is running once more and what the tool syncs from agrees with what you deployed.